`claude_*_viewed` counts in the Claude Compliance API Activity Feed vary by platform. These activities, such as `claude_chat_viewed`, are logged when a Claude app loads content from Anthropic's servers, and the web, desktop and mobile apps load at different moments. Some loads happen in the background, and an app can display a cached copy with no load. The totals correspond neither to messages sent nor to screens viewed.